A forced tool call, where the request requires Claude to call a tool, conflicts with thinking in the Claude Messages API. The same is true of a prefill, where the request supplies the beginning of Claude's reply. Thinking is Claude's reasoning before an answer. With either of these in a request, one of two results follows: thinking is skipped, or the API returns an error.